**Q: Scripting a post-publish check against the MCP Registry search. Response shape?**

You get a JSON object with a top-level `servers` array. Send the request to `/v0.1/servers?search=<server-name>`:

```bash
curl "https://registry.modelcontextprotocol.io/v0.1/servers?search=io.github.my-username/weather"
```

For a server that was published successfully, its metadata appears inside that array. Abbreviated, the response looks like this:

```text
{"servers":[{ ... "name":"io.github.my-username/weather" ... }]}
```

The dots stand for omitted content, so inspect a real response before you hard-code a path to the `name` field. Your check passes when the array contains metadata with your server's name. Since the MCP Registry is in preview, breaking changes may occur before general availability, which matters for a script that depends on this API.